Volunteers at a housing nonprofit report that Claude is off in their Slack channel, though the channel has nothing saved about it. The nonprofit's part-time administrator suspects a higher level and wants to know exactly which parent channel or workspace is responsible.

The Anthropic Terraform provider, currently in public beta, exposes this in its `anthropic_beta_claude_tag_slack_channels` data source. The `enabled` setting says whether Claude is on, and the nearest settings level that sets it decides. `items.sources.enabled` names that level. Its `slack_parent_channel` attribute carries `slack_channel_id`, the parent channel's identifier, which starts with `slch_`. Its `slack_workspace` attribute carries `slack_workspace_id`, the workspace's identifier, which starts with `slws_`. These differ from Slack's own codes, which begin with `C`, `G` or `T`.

She reads the channel with inheritance included:

```hcl
data "anthropic_beta_claude_tag_slack_channels" "volunteers" {
  slack_workspace_id = "T0123ABCD"
  slack_channel_id   = "C0456EFGH"
  include_inherited  = true
}
```